Yardi Matrix, the real estate market intelligence plugin in the Claude marketplace, lists five tools whose names start with the prefix "Role_1". They are the last five entries in the list of 24 tools on the plugin's claude.com page, given in this order:

```
Role_1_Distressed_Asset
Role_1_GSE_Loan_Watch
Role_1_Late_Cycle_Construction
Role_1_Low_DSCR_Identifier
Role_1_Maturing_Loans_Next_2yr
```